When a user asks Claude to open a file attached to an email, Claude relies on a tool that Claude Desktop supplies for the purpose. In third-party inference deployments running 19.56994.0 or later, the app extends the organization's managed Google Gmail MCP server with one extra tool for opening and saving attachments no larger than 12 MB apiece. That added tool is named `download_gmail_attachment`.